**Two staff-only MCP servers, two sign-in options**

Searching a staff handbook and booking meeting rooms are both unsafe to leave open to the internet, but they differ in one way when Claude calls them through an MCP server. The handbook search works without knowing the user, so an API key, a long password for the server, is enough. Room booking has to know who each user is. Recording who did something, showing someone their own data, or restricting a tool to certain members of an organization all require per-person sign-in, and the option that provides it is OAuth.